**We're staying on Opus 4.6 for now. Is the thinking budget gone for us too?**

*People keep saying `budget_tokens` was removed from the Claude API. Our TypeScript backend is pinned to Opus 4.6, with a few jobs on Sonnet 4.6, and I can't tell whether that includes us.*

For your two models, the status is deprecated, which is a step short of removed. Removal, with a 400 when the parameter is sent, applies to Fable / Mythos 5/5.1/5.2, Opus 4.7+ and Sonnet 5+.

Deprecated still means that a fixed budget is not the mode to use. On Opus 4.6 and Sonnet 4.6, use adaptive thinking, which needs no token count. Replace the budget form in `client.messages.create` with:

```typescript
thinking: { type: "adaptive" },
```